At a small design agency, Noor set up a Claude Tag rule with the single host entry `*.example.com`. Sessions reach `docs.example.com` without trouble, yet the rule does nothing for plain `example.com`, and she wonders whether it is broken.

The rule is behaving as defined. In a Bundle Domain, which is a Bundle's network rule, each `match.hosts` entry is either a hostname or `*.` followed by a domain. The wildcard form `*.example.com` does not cover `example.com` itself. Covering the bare domain and the names beneath it takes two entries.

Noor fixes this with Update Bundle Domain, the beta Claude API endpoint at `POST /v1/organizations/claude_tag/bundles/{bundle_id}/domains/{domain_id}`:

```json
{"match": {"hosts": ["example.com", "*.example.com"]}}
```

Because `hosts` is sent as the whole list, she repeats the wildcard entry rather than sending only the missing hostname.